**Stopping Claude Code from updating itself in the proxy's container**

Claude Code must not auto-update inside the image that runs the self-hosted Agent Proxy in Kubernetes, a deployment option for this public beta feature. An operator can choose either of two places to switch it off. One is the settings file for the proxy's user, included in the image. The second is the container's environment, where the variable `DISABLE_AUTOUPDATER` does the job; the example image sets it to `1` with the Dockerfile line `ENV DISABLE_AUTOUPDATER=1`.